**Polling a Message Batch until it completes**

After sending a Message Batch (a group of Message creation requests) to the Claude API, a client needs a way to check whether it has finished. The beta reference offers an idempotent endpoint that serves for this polling. Its response includes a `results_url` field, and requesting that URL is how the batch's results are reached. The endpoint is named Retrieve a Message Batch, at `GET /v1/messages/batches/{message_batch_id}`.